**Zoom Video SDK compared: Linux versus Windows and macOS**

The `video-sdk/linux` skill in the partner-built Zoom plugin (anthropics/knowledge-work-plugins on GitHub) sets the Linux edition of the Zoom Video SDK against the Windows and Mac editions on six points.

| Feature | Linux | Windows/Mac |
|---|---|---|
| Canvas API | Not available | Available |
| Raw Data Pipe | Only option | Available |
| UI integration | Qt, GTK, SDL2, OpenGL | Win32/WinForms/WPF, Cocoa |
| Headless support | Excellent (Docker) | Limited |
| Audio | PulseAudio required | Native |
| Virtual devices | Required for headless | Optional |

Rendering is where the platforms first diverge. Windows and macOS developers have both the Canvas API and the Raw Data Pipe. Linux developers have no Canvas API, so the Raw Data Pipe, which delivers raw YUV420 video frames, is their sole way to render video.

Among the four Linux UI options, the skill marks Qt integration as recommended and GTK integration as supported.

Headless operation, meaning running without a display, favors Linux in the skill's rating: excellent under Docker, against limited on Windows/Mac. Two conditions come with the platform. Audio on Linux depends on PulseAudio, and a headless Linux application needs virtual devices. On Windows/Mac, audio is native and virtual devices can be left out.

The skill's overview of the Linux SDK matches this profile. It calls the SDK a C++ library optimized for display-free bots on Docker or WSL, for capturing YUV420 video and PCM audio, and for injecting custom media through a virtual camera or mic. The same overview names screen-share capture or injection, cloud recording to Zoom cloud, streaming to RTMP endpoints, real-time transcription and Qt/GTK integration.